**An empty `mcpServers` map in `managed-mcp.json`**

A `managed-mcp.json` file whose server map is empty disables MCP in Claude Code:

```json
{
  "mcpServers": {}
}
```

It blocks every MCP server except the ones that load under exclusive control, such as in-process servers registered by the app that started the session. `claude mcp add` fails with `Cannot add MCP server: enterprise MCP configuration is active and has exclusive control over MCP servers`. Servers that users configured earlier in Claude Code stop loading by each user's next session.